Calendar integration in Claude on iOS lets Claude read and manage the user's calendar. Claude requests calendar access if it isn't already granted. To check availability, it reads the calendar and identifies free slots. To create an event or schedule a meeting, it prepares the details and adds them to the calendar, and this includes recurring events such as "Add a weekly team standup every Monday at 9 AM." The ability to edit an event depends on the user's ownership of that event.